Priya's video service lets Claude start rendering jobs that sometimes run for an hour. When Claude has nothing to do until a job finishes, conversations stall with no upper bound, and she wants each pause capped at ten minutes.

The Claude Messages API's wait tool is what the model calls while a running tool call has no result yet. Its optional `max_wait_seconds` sets the longest single wait, from 1 to 86400 seconds:

```json
{"type": "wait_20261101", "name": "wait", "max_wait_seconds": 600}
```

Claude is told this limit, but the API does not enforce it and does not wait. Priya's code must run the timer, then send the next request when a result is ready or when `max_wait_seconds` (or any `timeout_seconds` in the `wait` call's input) has passed, answering the `wait` call with its own `tool_result`. She declares the tool from the conversation's first request.